Archiving something that a Claude Managed Agents deployment depends on can leave that deployment auto-paused once a scheduled fire records a failed run. In this beta API, the deployment object (an agent set up to run autonomously) then names what was archived. An archived vault of stored credentials shows as `vault_archived_error`, an archived memory store as `memory_store_archived_error`, and an archived workspace, environment or agent as `workspace_archived_error`, `environment_archived_error` or `agent_archived_error`. The value sits in `paused_reason.error.type`, under a `paused_reason` whose own type is `"error"`:

```json
"paused_reason": {
  "type": "error",
  "error": { "type": "agent_archived_error" }
}
```